**Do I have to split documents myself before using citations?**

*Pre-chunk for Claude citations, or does the API do it?*

It depends on the document type you send to the Claude API. Chunks are the smallest units a citation can reference, and they are produced as follows:

- **Plain text:** the API automatically chunks the content into sentences.
- **PDF:** the API extracts the text and chunks it into sentences.
- **Custom content:** the API takes the content blocks you provide as they are and does no further chunking.

Plain text and PDFs need no splitting from you. With a custom content document, the block boundaries you choose are the ones that citations use, so the splitting is yours to decide.